**Custom** is the one role type through which custom roles reach the Security posture page in claude.ai. Role type is listed for each member on the Members page. If it says **Custom**, a custom role assigned to the member's group can grant access to the page. If it says something else, such as **User** or **Admin**, custom roles give that member no access to the page at all.